An email-sending tool invoked with unfinished input is the kind of mistake to guard against in Claude API tool use. A stream helper can hand back a final message whose last block is a `tool_use` call with incomplete input. Counting calls is no reliable check either, since a successful response may carry fewer of them than Claude made. Execution should wait for the `message_stop` event when streaming, and in every case for `stop_reason: "tool_use"`.